**How Claude brings up an earlier conversation**

A user can ask Claude in a new chat what was decided in a previous one, and Claude can look it up among the chats and tasks stored on that device. This works in Claude Desktop on third-party (3P) starting with version 19.56994.0; before that, Claude has only a list of tasks. Either the user or the administrator can switch the ability off. The feature responsible is Claude's search of past chats.